**Q: Claude Platform on AWS, listing workspace rate limits. What URL? Where does the region go?**

The region goes in the hostname. On Claude Platform on AWS, the Claude API's List Workspace Rate Limits endpoint takes a GET request at this address:

```
https://aws-external-anthropic.$AWS_REGION.api.aws/v1/organizations/workspaces/$WORKSPACE_ID/rate_limits
```

Put your AWS region in `$AWS_REGION`, between `aws-external-anthropic.` and `.api.aws`. Put the ID of the workspace whose limits you want in `$WORKSPACE_ID`. Everything after the host is the same path that the endpoint has on `api.anthropic.com`. The region appears a second time in the request, in curl's SigV4 signing option `--aws-sigv4 "aws:amz:$AWS_REGION:aws-external-anthropic"`, and both places use the same `$AWS_REGION` variable.